An online furniture shop wants a product-question box. A shopper asks whether a sofa fits through a narrow door, the server sends one request, and one answer comes back. The developer also wants to decide exactly which earlier messages get sent and when the stock lookup runs.

The Messages API on Claude Platform suits this. It is direct access to Claude models and works best for single-turn responses and low-level control. That control comes with three jobs for the developer. She writes the tool loop, the code that runs a tool Claude asks for and returns the result. She manages the conversation history herself. If a sandbox is needed, she brings her own. A single turn in the Python SDK:

```python
import anthropic

client = anthropic.Anthropic()
message = client.messages.create(
    model="claude-opus-5-6",
    max_tokens=1024,
    messages=[{"role": "user", "content": "How do I measure a doorway for a sofa?"}],
)
```